**Rebuilding a one-line-per-employee table for Claude Enterprise**

A table listing each person once, with usage or cost beside the name, used to come straight from `user_usage_report` or `user_cost_report`. The beta Usage and Cost Analytics API has no separate per-user endpoint, so the same table comes from `/analytics/usage` or `/analytics/cost` with two parameters. Grouping by actor alone is not sufficient, because it also returns identities that are not users and an `actor: null` row for unattributed usage. Adding the user filter gives the complete setting: `group_by[]=actor&actor_types[]=user_actor`.